Every Monday, Olivia opens a terminal just to ask Claude Code for a summary of stale dependencies. She would like that job to live in the cloud on a schedule instead.

Cloud scheduled tasks, formerly called routines, run on claude.ai, and she can set one up with the `/schedule` command. Behind it is the `RemoteTrigger` tool, which creates, updates, runs, and lists these tasks. On Claude Code v2.1.317 or later, creating, changing, or running a task needs permission. The tool requires a Pro, Max, Ultra, Team, or Enterprise plan, and organization policies can remove it. It is not available on Amazon Bedrock, Claude Platform on AWS, Google Cloud's Agent Platform, or Microsoft Foundry. Olivia is on Max, so she runs `/schedule`, grants permission, and creates the weekly task.